Last year a customer support lead tried an AI tool for summarizing long ticket threads, got a poor result, and told the team it couldn't be done. Nobody has tried since. His manager, Elena, has room on the agenda for one idea about AI and wants the one that matters most.

Claude Academy's tutorial "Building AI-fluent organizations" lists seven mindsets, or beliefs about AI, and recommends that a leader who focuses on only one start with this: today's AI is the worst you'll ever use. People who truly believe it keep returning to retest old assumptions and try new things. Where the belief hasn't taken hold, ideas of what AI can do get frozen in time and innovation stalls.

Elena can present that mindset and ask the team to run the ticket summary test again.